**Dataset tools in the Apify plugin**

`get-dataset` is one of four dataset tools that the Apify plugin for Claude includes. The other three extend the same name with a suffix: `get-dataset-items`, `get-dataset-list` and `get-dataset-schema`. All four appear in the tool list on Apify's page in the Claude marketplace, which describes Apify as a marketplace of tools, called Actors, for extracting structured data from websites.